No Plugins API endpoint on Claude Platform accepts an `Idempotency-Key`, so a blind resend can store the same files twice, and a single version cannot be deleted afterward. For that reason, an ambiguous failure of Create a plugin or Create a version calls for a look at what the first attempt left behind. Ambiguous means a `5xx` status, no response at all, or an error that might be the result of a retry you made yourself. The step is finding out whether the upload was stored, and it comes before you go on.